Follow one tool call from a Claude Enterprise member to an MCP server on a tunnel, and it covers three legs. It leaves the member's app for Anthropic by way of Anthropic's content delivery network (CDN), the path that all Claude requests and responses take. From Anthropic it passes across the CDN again and arrives at your proxy through the connection that the tunnel client holds. Your proxy then decrypts it and sends it down a route to the server. The MCP tunnel is what protects the traffic between Anthropic and the tunnel stack in your network.